**What does "view" mean for MCP Apps in Claude, and where do app tools live?**

New to MCP Apps. People keep saying "register the tool in the view" and I'm not sure what the view is. Is it my server? The whole app?

**Answer:** It's neither. A view is a single rendered instance of your app's UI inside Claude. It has a script, and that script is where app tools go.

An app tool is an action that Claude can call to change what your app shows while the user has it open, such as adding an item to a list. To give Claude that action, you register the tool in the view's script. App tools aren't available in every organization or conversation.